Enterprise Frontier Safeguards (EFS), a beta offering on Claude Platform, is unavailable to any organization that has HIPAA readiness turned on. It also can't be combined with some Anthropic access programs, so tell your Anthropic account team or Anthropic support which programs your organizations use. One combination is confirmed to be allowed: EFS together with the Cyber Verification Program.